Because a statement of facts is meant for eventual external use, in briefs, disclosures or negotiation with a counterparty, entries whose privilege status counsel has not confirmed are kept out of it by default. The exclusion applies when `privilege_posture == B-mixed` and covers entries marked 🔒-flagged as well as 🔒-review. It can be overridden only with an explicit `--include-flagged` acknowledgment from the user, and that acknowledgment is recorded permanently in the header of the output. This is the privilege filter of the SoF format in `/chronology`, from the litigation-legal plugin of Anthropic's claude-for-legal repository.